The CodeRabbit team's best practices for planning with AI, published by Anthropic on May 27, 2026, number four. First, be explicit in specifications to the AI and also define what you want in the MPP (maximum possible product). Second, ask Claude what is missing and which parts of the plan are implicit assumptions instead of explicit specifications. Third, ask Claude to help identify workflows and edge cases you may not have taken into account. Fourth, create a record of work, a chronicle of planning artifacts that is saved and reused, to confirm the output matches intent before rollout.